**Five legal-builder-hub commands compared**

Anthropic's legal-builder-hub plugin (repository anthropics/claude-for-legal) manages community legal skills, which are published in GitHub registries. Its cold-start-interview skill presents five commands as the things the plugin does best.

| Command | Job | Detail |
|---|---|---|
| `/legal-builder-hub:registry-browser` | Browse community legal skills | Shows what other practitioners have built for your practice area; also how you add registries beyond the default one |
| `/legal-builder-hub:skill-installer` | Install a skill from a registry | The skill is license-gated and allowlist-checked before it runs |
| `/legal-builder-hub:auto-updater` | Check for updates | Shows which installed skills have newer versions in their source registry |
| `/legal-builder-hub:related-skills-surfacer` | Recommend skills | Works from recent activity in your other plugins |
| `/legal-builder-hub:skills-qa` | Evaluate a skill | Applies the Legal Skill Design Framework |

Two of these commands help with discovery, from different directions. With the registry browser, the user goes looking. The related-skills-surfacer comes to the user: it nudges them when they are doing something the community has a skill for. The setup interview has Claude ask whether those nudges should be on or off.

The installer and skills-qa both examine a skill, with different tests. The installer applies the license gate and the allowlist check, the allowlist being the file that declares which registries, publishers and MCP connectors are allowed. The skills-qa command measures a skill against the Legal Skill Design Framework, which covers nine design parameters, three failure modes and a trust-surface check.

The auto-updater concerns skills that are already installed, comparing them with their source registry to show where a newer version exists.